An admin has to step in when an organization has switched Claude Cowork off, so a member who wants to run Cowork tasks should ask one to enable it. The visible symptom on a legacy account is that the separate **Chat** and **Cowork** options are missing from the message box. To confirm this cause, the member opens Claude Desktop and goes to **Settings > Cowork**, where the text "Cowork isn't enabled for your organization" identifies it.